`availableModels` is a Claude Code setting that an organization can configure through `managed-settings.json`, and it works together with Claude Enterprise model access settings (the model controls in Organization settings > Models). In the Claude Code CLI and IDE, members see only the models that both appear in `availableModels` and are enabled by their model access settings. A model removed by either one is unavailable.